The best-practices guide of the earnings-analysis skill (earnings-reviewer plugin, anthropics/financial-services repository) shows what a good earnings update headline contains. It names the company and quarter, states the key takeaway or driver, and gives the analyst's view, such as a rating action or price target (PT). One good example reads "Apple Q1 FY24: Services Beat, iPhone Miss - Mixed Quarter, Lowering PT to $185". The guide rejects "Nike Quarterly Update" as too generic with no takeaway, "Company Reports Earnings" for stating the obvious with no analysis, and "Q3 Results Analysis" for having no company name and no view.